The owner of a small bicycle shop has two different needs. Today he wants a quick look at one supplier's page. Every month, he also wants the same product details collected from a long list of pages in a consistent format.

The Nimble plugin for Claude addresses these with two complementary skills. The Web Expert skill is for immediate data retrieval, which fits today's question about the supplier. The Agent Builder skill is reusable and creates structured extraction workflows that run at scale, which fits the monthly collection. He would ask Claude to fetch the supplier's page for the first need, and ask it to build a reusable extractor for the second.